# Questions and answers: writing a listener for the Claude Agent SDK email-agent demo

**Who creates listener files?** In the email-agent demo from anthropics/claude-agent-sdk-demos, the agent does. An addition to its system prompt explains that it can create event listeners, which are scripts that monitor for specific conditions. It writes a TypeScript file into `agent/custom_scripts/listeners/` with the Write tool, and the listener activates automatically.

**What must the file contain?** It needs two exports, a `config` object and a `handler` function:

```typescript
import type { ListenerConfig, Email, ListenerContext } from "../types";

export const config: ListenerConfig = {
  id: "boss_urgent",
  name: "Boss Urgent Watcher",
  enabled: true,
  event: "email_received"
};

export async function handler(email: Email, context: ListenerContext): Promise<void> {
  if (!email.from.includes("boss@company.com")) return;

  await context.notify(`Urgent from boss: ${email.subject}`, {
    priority: "high"
  });

  await context.starEmail(email.messageId);
}
```

**Where does the sender condition go?** It goes in the handler. The `config` selects the event, and the handler filters emails before acting on them.

**How should things be named?** Give the listener an `id` that is descriptive and unique. Write the `name` for people, since it appears in the UI. Use kebab-case for the file and make it reflect the purpose, as in `boss-urgent.ts`.

**When is a notification justified?** Send one only when the event is truly important. Set a fitting `priority` (`"low"`, `"normal"` or `"high"`) in the options of `notify`, and provide relevant quick actions with the notification.

**Is there anything to be careful about?** Side effects such as starring and archiving are permanent, so the `starEmail` call above should run only for emails that the filter was meant to match.